**`my_agent.py` stuck on "looking for existing agent" in Agent Battle. Why?**

The likely culprit is a stale `.agent_cache.json` file that points at a dead agent. According to the `cwc-fix` troubleshooting command in anthropics/cwc-workshops, this one cause explains two symptoms: the script hanging forever at "looking for existing agent", and the script reporting "no tools". In either case, delete the cache file and try again:

```bash
rm -f .agent_cache.json
python3 my_agent.py
```